Leaving a value out and stating that it is empty are two cases that a veterinary-clinic reminder service wants to test separately. Its Go developer tried assigning an empty struct, but the Anthropic Go SDK simply dropped the field from the Claude API request.

Sending a literal JSON `null` takes one of two helpers from the SDK's `param` package. For an optional primitive, whose type is the wrapper `param.Opt[T]`, assign `param.Null[T]()`. For a field that holds a struct `T`, assign `param.NullStruct[T]()`. A single check, `param.IsNull`, recognizes either. In this illustration, `p` is a request struct with an optional string `Name` and a struct `Point`:

```go
p.Name = param.Null[string]()
p.Point = param.NullStruct[Point]()

param.IsNull(p.Name)  // true
param.IsNull(p.Point) // true
```

Both fields now serialize as `null`.